`coworkEgressAllowedHosts`, a Claude Desktop setting for third-party (3P) deployments, changed how it treated port-scoped entries in v1.32352.0 (2026-08-17). A `:port` suffix on a host began applying to shell commands and package installs in Cowork sessions as well. Before that version, those commands and installs could not reach a port-scoped host at all.